Novelists using a drafting companion keep one conversation going for an entire manuscript. The app already has the Claude API clear older content on the server, and its developer would also like to stop uploading the whole history each turn.

Both ideas aim at the same long conversations. Context editing clears older content on the server, compaction summarizes it, and a message thread lets calls after the first send only new messages. The Message Threads documentation lists what a thread doesn't support. Where a thread excludes a technique that the app needs, the developer should measure the two as alternatives: one version with the thread, one with the other technique.

Whatever is used in the excluded technique's place changes what the model reads. Recall therefore needs checking again on the eval, the app's quality test set, for example with questions about early chapters.